Lena runs an MCP tool that renders email templates, so its input already contains double braces, as in `Hello {{name}}`. She wants to load-test it and worries that the test will mangle her template text.

The MCP Inspector leaves it alone. Its load-test placeholders are `{{seq}}`, `{{worker}}`, `{{uuid}}` and `{{rand:<min>-<max>}}`, and anything else in double braces is sent as written:

```bash
mcp-inspector --cli <server> --method tools/call --tool-name render \
  --tool-arg 'template=Hello {{name}}' --tool-arg id=user-{{seq}} \
  --load --load-requests 1000
```

Here `{{name}}` reaches the server untouched, while `{{seq}}` becomes the call's number. Placeholders work in any string value of a call's arguments: `--tool-arg`, `--tool-args-json`, a row of a `--load-args-file`, and a scenario step's `args` and `uri`. They work only in a `--load` run.